A prompt for an advisor call is the substitute when `tool_choice` cannot force one with the Claude API's beta advisor tool, in which an executor model consults a stronger advisor model. The right prompt depends on the executor. Opus executors have a separate prompting approach for increasing advisor calls. Other executors use the mid-conversation nudge, a short reminder sent as an additional user message when the advisor has not been called yet. A prompt guarantees nothing, unlike forcing, so measure how often the executor really makes the call.